**I'm a new analyst and my fund just rolled out Claude Enterprise. If I ask it something about our internal research, will it tell me where the answer came from?**

Yes. In Claude Enterprise, as Anthropic's guide "The AI investment firm" describes it, teams ask questions across the firm's research, data, and documents, and the answers come back with citations. The guide names two requests that analysts make. One is asking Claude to get them up to speed on a name, and the other is asking it to draft a first take.